Tool use through the beta MCP connector depends on what the user asks for. A supported model such as `claude-opus-5-6` calls a tool on a connected Model Context Protocol (MCP) server when the request maps to the capability that the tool describes. General knowledge questions about the service get a direct answer instead. With a Notion server attached to the Messages API request, "what's in my Projects database?" leads to a tool call, whereas "how do Notion databases work?" does not.